Forty car dealerships use the same lead-follow-up assistant on Claude Platform, and one dealer group wants a bucket of its own. The vendor's developer plans to connect the bucket today and note in a spreadsheet whose it is, then assign the owner properly next week.

Enterprise Frontier Safeguards (EFS) doesn't allow that order. A customer's bucket is tied to one customer through their user profile, the profile that Anthropic approved after the vendor onboarded them. The profile must be set at the moment the bucket is connected, and it can't be added later. A bucket connected without it can end up holding other customers' data.

In the Claude Console, the developer selects **Use this storage destination exclusively for one of your customers** and picks the dealer group's profile. With the Admin API, the developer sends the profile's ID as `user_profile_id` in `POST /v1/organizations/external_storage`.